**Q: I can't find the Terraform module for EFS buckets on Google Cloud. Where do I get it, and what do I do with it?**

Your Anthropic account team sends it to you once your organization is approved as an Enterprise Frontier Safeguards (EFS) platform, meaning a company that offers EFS to its own customers. This applies to EFS (beta) on Claude models on Google Cloud (Google managed). The module is for the Cloud Storage buckets that hold retained prompts and responses.

Unpack the archive into a `module` folder:

```bash
mkdir module && tar -xf download.tar -C module
```

Then check the files by following the instructions in `module/cms-setup/README.md`.